A senior analyst will review a model built on tidied data, and she wants to trace every cleaned value back to what was originally entered. Pasted-over numbers would leave her nothing to follow.

The clean-data-xls skill, in the financial-analysis plugin of Anthropic's anthropics/financial-services repository, prefers formulas over hardcoded cleaned values. Where the cleaned output can be expressed as a formula, it tells Claude to write that formula in an adjacent helper column instead of computing the result in Python and overwriting the original. Its examples are:

```
=TRIM(A2)
=VALUE(SUBSTITUTE(B2,"$",""))
=UPPER(C2)
=DATEVALUE(D2)
```

The reason the skill gives is that this "keeps the transformation transparent and auditable." With the original entry in one column and the formula beside it, the analyst can click a cleaned cell and read how it was produced.